**Text embeddings**

A text embedding is a numerical representation of a text string, expressed as a vector of floating point numbers. That is the definition given in the embeddings guide of Anthropic's Claude Cookbooks repository (`third_party/VoyageAI/how_to_create_embeddings.md`). The guide explains that the distance between two embeddings can be used to measure how related the two pieces of text are, and it names cosine similarity as the popular choice for this comparison. Smaller distances predict higher relatedness.